Disabling group mappings in a Claude Enterprise organization with SCIM provisioning gives admins back the ability to assign member roles and seat tiers manually, which is not possible while a mapping enforces them. Existing members keep the roles they currently have. New members are assigned the User role, and an admin who wants custom role permissions enabled for such a member has to change that member's role to "Custom".